**`was found without a corresponding ... block`: a three-way decision**

`was found without a corresponding ... block` is a Claude API request error raised when a follow-up request stops a waiting server tool from running. The `...` stands for text that varies. Work through three cases in order and act on the first match:

1. The request no longer defines the tool: resend the same `tools`, plus the same `mcp_servers` for an MCP tool.
2. The previous `stop_reason` was `tool_use`: send only `tool_result` blocks.
3. The previous `stop_reason` was `pause_turn`: remove the user message that was added.